**Code review: an endpoint that serves an MCP Server Card**

A pull request adds a Server Card, the public metadata document that describes a remote MCP server before connection. The review applies the security guidance of SEP-2127 (created 2026-01-21, Final). The request and response, with the card abridged, look like this:

```
GET http://mcp.example.com/mcp/server-card

Access-Control-Allow-Origin: *

{
  "name": "weather",
  "version": "1.2.0",
  "description": "Forecasts. Backend runs on internal host 10.0.4.12."
}
```

**Blocking: the `description` value.** It reveals an internal host. Cards are public by design, and servers MUST NOT include credentials, internal network topology, proprietary logic, or user/session-specific data. Remove the address.

**Please change: the `http://` scheme.** Cards SHOULD be served over HTTPS with certificate validation. The harm from tampering is bounded: cards are advisory and clients verify their claims against live runtime metadata, so a compromised card primarily affects discoverability rather than security. The recommendation still applies.

**Please change: no rate limit.** The pull request leaves this route unthrottled. To limit denial of service, servers SHOULD rate-limit discovery endpoints. On the other side, clients SHOULD respect cache headers.

**Approved: the CORS header.** CORS controls which web origins may read a response in a browser. `Access-Control-Allow-Origin: *` is acceptable here because a card carries only public, read-only metadata, which is one more reason the first comment is blocking.

**Before merging.** The full threat model and the normative CORS, caching and transport requirements live in the discovery documentation of `modelcontextprotocol/experimental-ext-server-card`, the repository where the extension is incubated (graduating to `ext-server-card` on acceptance). It also holds the TypeScript schema that is the single source of truth, the generated JSON Schema, and valid and invalid example documents to compare this card against.